Section 6.1.1 (Study Intervention Description) of the FDA Clinical Protocol Template, shipped with the clinical-trial-protocol skill in Anthropic's anthropics/healthcare repository, has a conditional instruction for device trials. When a device study is conducted under an Investigational Device Exemption (IDE) and is determined to be non-significant risk, so that only abbreviated IDE requirements apply, the protocol writer provides the justification in 6.1.1.